**Q: I'm reviewing credential storage for our agency. Are all the sign-in tokens Claude Desktop keeps encrypted on disk? I'd been assuming yes across the board.**

Not across the board. On Claude for Government, Claude Desktop encrypts the OAuth tokens for two kinds of connector: the built-in Microsoft 365 connector and connectors that an administrator has added. Those tokens stay on each user's device, protected by the operating system, meaning macOS Keychain on a Mac and DPAPI on Windows. The exception is a user's sign-in to a server declared by a plugin. That credential is kept a different way, and on Windows and Linux it is left unencrypted, so account for plugin-declared servers separately in your review.